**Q: One of my engineers opened Claude Code this morning and our organization's MCP servers were missing. `/status` says they're "withheld." Her machine has had our settings for weeks, so shouldn't the cached copy just work?**

The cached copy isn't used on its own for this key. When `managedMcpServers` (the setting that provides remote MCP servers, in Claude Code v2.1.259 or later) arrives through server-managed settings, a machine with cached settings withholds its cached copy of the key until the server confirms the settings for that session. Claude Code waits for the confirmation before it loads MCP servers. If the confirmation fails, the session continues without the provided servers and `/status` reports them as withheld. That message means the confirmation failed for her session.